Raising the effort level of a US-pinned agent in the Claude Managed Agents beta can unpin it by accident. The update has to supply `model`, and the new object takes the place of the stored one in full, so a missing geo key erases the pin. To keep it, repeat `inference_geo` in the object; to move the pin, give that key the other value. A Python update that preserves it:

```python
updated_agent = client.beta.agents.update(
    agent.id,
    version=agent.version,
    model={"id": "claude-opus-5-6", "effort": "high", "inference_geo": "us"},
)
```